The leak response for a Claude Enterprise research preview MCP tunnel that says "Use connect tokens for this tunnel" or shows a **Beta token** is a list of three cases, and each one that applies gets followed:

- **Beta token:** an Owner rotates it, which disconnects the tunnel clients using it, and contacts the Anthropic account team.
- **Tunnels API key, cluster, host or Owner's account:** an Owner begins by revoking each active key.
- **Anything else:** follow the compromise procedure if a compromise case applies, and the leaked-token procedure otherwise.